**"The block is bound to a different conversation" as a match string**

"The block is bound to a different conversation" is the only text that code should match to recognize the Claude API's prefix check error on models with preserved thinking, such as `claude-sonnet-5-6`; the rest of the message can change. Matching text is normally discouraged, but this case is an exception: all 400 errors share the type `invalid_request_error`, and this one has no `error.details.error_code`. In Python, given the error's `message` field as a string:

```python
def is_prefix_error(message: str) -> bool:
    return "The block is bound to a different conversation" in message
```